**Glossary by example: the pieces of an async Rust call to Claude**

Each term below refers to this `src/main.rs`, which uses the Anthropic Rust SDK to query Claude Opus 5.6:

```rust
use anthropic::{
    Client,
    types::messages::{MessageCreateParams, MessageParam, Model},
};

#[tokio::main]
async fn main() -> anthropic::Result<()> {
    let client = Client::from_env()?;

    let question = MessageParam::user("How do sourdough starters work?");
    let params = MessageCreateParams::builder()
        .model(Model::ClaudeOpus5_6)
        .max_tokens(1000)
        .messages([question])
        .build();
    let message = client.messages().create(params).await?;

    println!("{}", message.text());
    Ok(())
}
```

**Dependencies.** There are two crates, `anthropic` and `tokio`, and Tokio is added with the features `macros` and `rt-multi-thread`:

```bash
cargo new claude-quickstart && cd claude-quickstart
cargo add anthropic
cargo add tokio --features macros,rt-multi-thread
```

After the generated contents of `src/main.rs` are swapped for the code above, `cargo run` starts the program.

**Crate root.** This is where `Client` is found, so it needs no longer path.

**`anthropic::types::messages`.** The module supplies `MessageCreateParams`, `MessageParam` and `Model`.

**`#[tokio::main]`.** The attribute sits above `async fn main()`, the function in which the request is awaited.

**`anthropic::Result<()>`.** `main` declares this return type, and its last line, `Ok(())`, is what a successful run returns.

**`?`.** The operator passes an error up to the caller. It occurs twice: after `Client::from_env()`, and after `.await` on the request.

**`Model::ClaudeOpus5_6` and `.max_tokens(1000)`.** These are the model and token-limit settings on the builder.

**`message.text()`.** The reply is printed through this one call. The program never iterates over content blocks.